Elementary students show what they learned in social studies in two different ways depending on age. Kindergarten through second grade either draw a picture and add 1–2 sentences, dictated or written, or take part in a class discussion with responses recorded by the teacher. Third through fifth graders write a single paragraph organized as claim, evidence and reasoning. These are the K–2 and 3–5 exit tickets, the end-of-lesson check specified by the `k12-lesson-plan-creation` skill in Anthropic's anthropics/k12-teacher-skills repository.